Reconnecting after a lost stream, or resuming after a restart, requires a Claude Managed Agents client to know where every tool call stands. One Python pattern derives that state from the events of the session itself. The same pattern works on several calls concurrently and tries again when an event fails to send. It is the reference custom tool loop, an `asyncio` client using `AsyncAnthropic`.